**Q: I came across something called /client-comms-log in one of Anthropic's repos. What is it, and where does it come from?**

It is a skill in the legal-clinic plugin, titled Claude for Law School Clinics, which lives in Anthropic's GitHub repository anthropics/claude-for-legal. The plugin is built for clinics where law students, supervised by clinical professors, provide free legal services. The /client-comms-log skill records communications with a clinic's clients, whether they happen by call, email, text, letter, in-person meeting or voicemail. Each case gets its own record, and that record is append-only, meaning entries are added and earlier ones are left as written. Every entry is dated and states the direction of the communication, the medium, a summary and the action items.